**Troubleshooting Claude Code logins after an admin tightens policy**

**"This organization doesn't allow signing in without an API key. Use an API key, or ask an admin."**
The Claude Console organization has turned off keyless sign-ins, and the developer chose **Sign in with your Console account**. Run `/login` again and choose **Create an API key**, or the key-creating option in the VS Code extension.

**A keyless Console sign-in still works after that setting was turned off.**
Existing sign-ins don't stop at once. Most end within eight hours and some outlast that. Run `/logout` (or `ant auth logout` for a sign-in made by `ant auth login`), then `/login`, and choose **Create an API key**.

**The session is refused after creating a key on a machine with `forceLoginOrgUUID`.**
With that managed setting deployed, Claude Code refuses a session when an Anthropic profile and an API key are both present. Log out before logging in to Console: `claude auth logout` in the shell for a keyless sign-in, `ant auth logout` for an `ant auth login` profile. The fresh Console login creates the key.

**Startup is blocked while `ANTHROPIC_API_KEY` is set.**
When `forceLoginMethod` or `forceLoginOrgUUID` is set, sessions that authenticate with `ANTHROPIC_API_KEY`, `ANTHROPIC_AUTH_TOKEN`, or `apiKeyHelper` are blocked at startup. Under `forceLoginOrgUUID` this holds even if managed settings supplied the credential. For a Console deployment, remove it and run `/login` to create a saved API key.

**Claude Code exits at startup with a claude.ai login that worked yesterday.**
The login belongs to an organization missing from `forceLoginOrgUUID`, and logins already on the machine aren't exempt. A new login to an unlisted organization reports an error too. To keep the login, an admin adds its organization to a `forceLoginOrgUUID` array.